The Memory Stores API in Claude Managed Agents (beta) manages memory stores, the workspace-scoped containers that keep memory across sessions. It has six operations:

| Operation | Request |
| --- | --- |
| CreateMemoryStore | `POST /v1/memory_stores` |
| ListMemoryStores | `GET /v1/memory_stores` |
| GetMemoryStore | `GET /v1/memory_stores/{memory_store_id}` |
| UpdateMemoryStore | `POST /v1/memory_stores/{memory_store_id}` |
| DeleteMemoryStore | `DELETE /v1/memory_stores/{memory_store_id}` |
| ArchiveMemoryStore | `POST /v1/memory_stores/{memory_store_id}/archive` |

These endpoints use the `anthropic-beta` header value `agent-memory-2026-07-22`, which the SDK sets for `client.beta.memory_stores.*` calls. Archiving has no reverse operation.